**Q: How do I get fast mode in a `claude -p` run?**

For Claude Code non-interactive mode outside a cloud session, fast mode has to be in the session's `--settings` value at startup before `/fast` is usable. Fast mode is the configuration that speeds up supported models by up to 2.5x at a higher cost per token. This command runs a single prompt on Opus 5.5 with it on:

```bash
claude -p "Summarize this project" --model claude-opus-5-5 --settings '{"fastMode": true}'
```

Any toggle you make afterwards applies only to that one session.